The engineering lead of a meal-planning app is writing a rollout plan. One line covers the arrangement in which Anthropic sends the team flagged messages to investigate, and two cells on that line are still blank: release stage and governing terms.

That arrangement is part of Enterprise Frontier Safeguards on Claude Platform, where each investigation request is called a Safety Case. Its release stage is beta. It's available under your agreement with Anthropic, and examples of the terms involved are the Internal use only terms, the Commercial Terms of Service (https://www.anthropic.com/legal/commercial-terms), and the Service Specific Terms (https://www.anthropic.com/legal/service-specific-terms).

The lead enters "beta" in the first cell. For the second, she points to the company's own agreement with Anthropic and links the two public terms pages beside it.